Signed in to Claude Academy with his work account, a sales trainer named Viktor searches with a loose description of a topic and finds little. A friend at another company gets good results from the same phrase.

Viktor checks under the search box and doesn't see the line "Search finds the most relevant pages for what you're looking for." Without that line, search matches keywords only, and his text isn't sent to the search service or to Google Cloud. This happens, for example, when a user is signed in and semantic search (matching by meaning) isn't available for their organization. Search also falls back to keywords when the service is unavailable.

In keyword mode, Viktor searches for words likely to appear on the page he wants.